Adding a skill and browsing skills are the two jobs on Claude Platform that need no skill ID, and the Skills API serves both from one URL. A script that first checks what exists and then creates a skill changes only the method between its two requests:

```http
GET /v1/skills
POST /v1/skills
```

The first line is List Skills and the second is Create Skill. The URL they share, `/v1/skills`, is the collection path of the Skills API.